**Q: A teammate built a deck in Claude Slides and a board in Claude Whiteboards. Which artifact types does our own key protect on Claude Enterprise?**

Both of those are protected. Customer-managed encryption keys (CMEK) on Claude Enterprise encrypt artifact content in conversations and in the **Artifacts** tab. The covered types are Claude Design, Claude Slides, Claude Docs, Claude Data, Claude Motion, Claude Sheets, Claude Whiteboards, and design systems, which are in beta.

One similarly named product is different. The standalone Claude Design app at claude.ai/design is retired, and its data might not be encrypted under your key. Claude Design content in conversations and the **Artifacts** tab is under your key.